A school business manager wonders whether a new office intern could ask Claude for the leadership team's budget drafts, which the intern cannot open in SharePoint. She also wonders whether Claude browses mailboxes in the background.

The Microsoft 365 connector for Claude answers both concerns through how it is built. Claude mirrors each user's existing Microsoft 365 permissions, so a member cannot reach anything through Claude that they couldn't already see directly in Microsoft 365. If the intern has no access to the drafts in SharePoint, asking Claude does not grant it.

As for timing, Claude accesses Microsoft 365 in two cases: when the user asks, or when a scheduled task that the user set up needs it. The manager therefore controls what the intern can retrieve by managing the intern's ordinary Microsoft 365 permissions.